A genealogy service's code hands an agent the job of drafting a family history booklet, then sends "Go ahead and start" in case the agent is waiting for permission.

The nudge is a mistake on Claude Managed Agents (beta). The job is an outcome, a task graded against a rubric and sent as a `user.define_outcome` event. The agent begins as soon as it receives that event and treats `description` as its task, so no `user.message` should accompany it as a kickoff. The developer deletes the message and moves any useful wording from it into `description`.

One exception exists. An outcome worded generally, such as "fixes the reported bug", does not contain its input, so the bug report is sent as a `user.message`. That message goes first and the outcome second, in one `initial_events` array. The booklet's description is already specific, so the exception does not apply.